An incident ticket at an e-bike repair marketplace has been open for five days. The bucket was repaired on day one, and the ticket is set to close only when Anthropic sends an all-clear message.

That message is `external_storage.recovered`, an organization webhook event (Claude API, beta) for customer-owned storage, and it might never arrive. The ticket should depend on the bucket's status instead. About a day after the time in `status.last_checked_at`, the engineer sends this request with an Admin API key or an `org:admin` token:

```http
GET /v1/organizations/external_storage/{external_storage_id}
anthropic-beta: efs-2026-10-01
```

Looking sooner tells little, because `status.healthy` usually stays `false` until Anthropic's next daily check passes. If it is still `false` after that day, he works through the fix for a bucket that stops working again and waits another cycle. Once it is `true`, he tells the Anthropic account team.